`environments/webhook-demo.yaml` declares the self-hosted environment for the webhook demo in the anthropics/claude-quickstarts repository. It sits in `managed-agents/self-hosted-sandboxes/webhook-demo/`. The environment it describes is a work queue, and the provider that you deploy drains that queue. The provider is one of the webhook-started demos: `cloudflare-containers/`, `cloudflare-worker/`, `daytona/`, `modal/` or `vercel/`.